**Troubleshooting: Claude Opus 5 replies are too long**

*Symptom.* After a chat product switches to Claude Opus 5, answers shown to users are noticeably longer than they were on an earlier Opus model. A developer drops the effort parameter to `low`, and the answers stay long.

*Cause.* Longer user-facing responses are the default behavior of Claude Opus 5 relative to prior Opus models. Effort is the wrong control for this, as it sets the amount of thinking and not the amount said. A lower setting may reduce thinking volume while leaving the visible response much as it was.

*Fix.* State the desired length in the prompt. A brief instruction works, such as this one for a user-facing multi-turn product:

```text
Keep responses focused, brief, and concise. Keep disclaimers and caveats short, and spend most of the response on the main answer. When asked to explain something, give a high-level summary unless an in-depth explanation is specifically requested.
```

*If the system prompt is long.* Keep the instruction above and add a compact reminder close to the end of the prompt:

```text
<tone_preference>
Keep outputs reasonably concise.
</tone_preference>
```

*If the excess text appears during agent runs.* Claude Opus 5 readily narrates while it works with tools, announcing upcoming steps, and its messages in agentic sessions are often longer than those of prior models. Reduce this by describing the rhythm and form you want. One workable pattern is a single sentence ahead of the first tool call, short updates only for an important finding or a change of course, and a closing message that opens with the outcome and puts supporting detail afterward.